**Bash as a general-purpose agent tool**

Bash is described by Anthropic as useful as a general-purpose tool that allows an agent built with the Claude Agent SDK to do flexible work using a computer. Anthropic's September 29, 2025 article illustrates this with its example email agent, whose user might have important information stored in attachments. Claude could write code to download the PDF, convert it to text, and search across it to find useful information.